**Where do I click to get my plugin repo checked for the Claude plugin directory? I don't want to actually submit it yet.**

You can get a full report without submitting anything. Open the developer portal at claude.ai/directory/manage and select **Submit new**. When it asks **What would you like to submit?**, choose **Plugin bundle**. On the **Source** step, enter your repository, then select **Validate**. The portal runs every Claude plugin directory check against the repository and shows a report in the form. Each finding is listed with its result, and many findings also come with a fix. The portal is open only to people who can submit plugins, so anyone else needs to ask such a person to run **Validate**.